**List RBAC Group Members (Claude API, beta)**

List RBAC Group Members is the beta Claude API endpoint that lists the members of one RBAC Group, a group in a Claude Enterprise tenant. The request uses GET, and its path is the group's own path, containing the `rbac_group_id`, followed by `/members`:

```
GET /v1/organizations/rbac_groups/{rbac_group_id}/members
```